**Solvely's visualizations: which model sped them up, and by how much?**

Claude Sonnet 3.7. Anthropic's case study of the education company Solvely.ai says its improved performance cut the generation time from minutes to seconds. Solvely had discovered Claude's coding abilities as its platform evolved, and those abilities let it build features such as real-time interactive visualizations for students. The case study calls the drop from minutes to seconds critical for maintaining engagement with Solvely's young user base.